**Q: I think I've hit a bug in `@anthropic-ai/claude-agent-sdk`. Where should I report it? I also have an idea for a feature, if there's a place for that.**

Both go to the same place. For the TypeScript Claude Agent SDK, file a GitHub issue in the `anthropics/claude-agent-sdk-typescript` repository:

https://github.com/anthropics/claude-agent-sdk-typescript/issues

Anthropic welcomes feedback there and uses GitHub issues for bug reports as well as feature requests, so you can open an issue for the bug and another for your idea. If you would also like to talk the problem over with other developers who build on the Claude Agent SDK, the Claude Developers Discord at https://anthropic.com/discord is the community for getting help and discussing projects.